**One of our systems counts parts individually and another counts boxes. How is Claude for Manufacturing meant to handle that when adding things up?**

The plugin's shared guidance, `absent-is-not-zero.md`, warns that units differ across plant data and that nothing announces the difference. Its examples are each versus box of twelve, inches versus millimetres, and pounds versus kilograms. Skills are told to detect the unit-of-measure column, the field that records which unit a quantity is in, and to flag a mismatch when they find one. They are not to sum silently across it. In the guidance's words, "A total computed across two units is not a total."